A backend developer named Tunde wants Claude to query his team's metrics service from a Slack channel. He drafts a message that pastes the API key into the thread, reasoning that the key has to reach the sandbox where Claude works.

In Claude Tag, the key takes a different route. Agent Proxy is the network layer that injects credentials into Claude's outbound requests. When a request matches the rules an admin set, Agent Proxy adds the credential at the network boundary, outside the sandbox.

Tunde should ask an Owner or a Claude Tag admin to add the metrics service as a connector that holds the API key. Each credential has a rule deciding which requests it can be attached to. A request that nothing allows (no rule, no domain entry, no environment network access setting) is blocked.